**Allow once for Gmail changes**

**Allow once** is the button that approves a single change when Claude asks permission to modify email through the Gmail connector, for instance to send a message or move one to Trash. Read the request first, then select it. The approval covers only that change, and Claude asks again next time.